**Reuse before you build: finding a runner for a Claude app's eval**

The `/claude-api hillclimb` flow improves a Claude-powered app in rounds: run an eval, read the failures, change the code, run again. It needs a *runnable eval*, meaning a script you start from the command line that drives one flow of the app through a fixed set of prompts and prints a score. Write down two things about that script: the exact command, and the place where it stores results for individual cases.

A printed score is not enough output. Every run has to save four items for each case:

1. the full transcript;
2. `model`;
3. `usage`, the input, output and cache token counts;
4. the grade dict, the grader's result for that case.

When the script you were given prints only an aggregate, the temptation is to write a new runner at once. Search the codebase first. A runner or wrapper for the same eval may already exist and may already persist those four items, in which case nothing new has to be built.

If the search finds nothing and you extend the script yourself, watch for one shortcut in particular. Suppose the script discards the model's output after grading, and you add a second pass that sends each prompt again just to record a transcript. The saved transcript and the saved grade now describe two different samples, so the failure you read may not be the failure that was scored. Capture the transcript from the same model call whose output goes to the grader.